Marisol is writing the welcome note for an architecture studio's rollout of Claude Desktop. Her draft says that chats go to Google, since the studio's charges arrive through Google Cloud and staff sign in with Google accounts. She wants the note to be accurate before sending it.

The studio connects Claude Desktop on 3P, the desktop app configured for third-party inference, to Claude Models on Google Cloud (Anthropic managed). That service is the Claude API: Google Cloud handles the billing, and Anthropic operates it. With this provider, users' conversations are sent to Anthropic, and they are governed by Anthropic's Commercial Terms of Service, published at https://www.anthropic.com/legal/commercial-terms.

Marisol rewrites the sentence to say that conversations in Claude Desktop are sent to Anthropic under its Commercial Terms of Service, and she includes the link for colleagues who want to read the terms.